An invoice-processing service always wants structured fields, so its developer wrote each request to make the model call one extraction tool every time. After the model ID was changed to `claude-fable-5-2`, every one of those calls began failing with a 400 error.

The cause is forced tool use, which is the practice of requiring a tool call through the `tool_choice` parameter. Claude Fable 5.2 rejects it. Two `tool_choice` types count as forcing, `any` and `tool`, and a request to Claude Fable 5.2 carrying either one gets a 400 error back.

Swapping `tool` for `any` therefore won't help, because both fail in the same way. To run the invoice service on Claude Fable 5.2, the developer has to find where the request sets `tool_choice` and stop sending those two types, reworking the extraction step so that it no longer relies on forcing a call.